**`BetaFederationIssuer`**

`BetaFederationIssuer` is the Claude API object that represents a federation issuer: a registered external OIDC identity provider. It records an identity provider that the organization trusts for the RFC 7523 jwt-bearer grant. The object's `type` is `"federation_issuer"`. Its `issuer_url` must match the `iss` claim of the JWT exactly. An excerpt of such an object looks like this:

```json
{
  "type": "federation_issuer",
  "name": "github-actions",
  "issuer_url": "https://token.actions.githubusercontent.com"
}
```